Before his team adopts a new integration for its coding agents, Dmitri, an engineering manager, writes a short note listing what the agents would be able to call. He needs the exact names and a line on each.

For Apollo GraphOS Tools, the hosted MCP server listed in the Claude marketplace as "GraphOS MCP Tools," the note has three entries:

- `ApolloDocsSearch`, called Docs Search, queries across Apollo's documentation for guides, examples and best practices.
- `ApolloDocsRead`, called Docs Read, retrieves the full Markdown content of any documentation page.
- `ApolloConnectorsSpec`, called Connectors Spec, opens up the official Apollo Connectors specification for REST-to-GraphQL integrations.

Two of the three tools work with Apollo's documentation, one to find pages and one to fetch them, and the third covers the Connectors specification.